For reading charts at `low` effort, the cheapest of three models Anthropic compared also scored highest. About $0.03 USD per chart bought 68.7 from Claude Opus 5.5, while $0.15 USD bought 62.5 from Claude Fable 5.1 and $0.16 USD bought 49 from Claude Opus 5. A higher mean, 80.0, came from Claude Fable 5.1 alone at its default `high` effort. The benchmark behind these figures is Chartography.